**`onLayoutNotification`**

`onLayoutNotification(RECT wnd_client_rect)` is a notification received by a video container in the Zoom Meeting SDK for Windows Custom UI. On receiving it, the app should recalculate every element position and apply each again with `SetPos`. The partner-built Zoom plugin in anthropics/knowledge-work-plugins offers a sample handler: active speaker across the top 70%, gallery elements dividing the bottom 30% evenly from left to right.

```cpp
void OnLayoutNotification(RECT clientRect) {
    int width = clientRect.right - clientRect.left;
    int height = clientRect.bottom - clientRect.top;

    RECT activeRect = { 0, 0, width, (int)(height * 0.7) };
    pActiveElement->SetPos(activeRect);

    int galleryTop = (int)(height * 0.7);
    int elemWidth = width / galleryCount;
    for (int i = 0; i < galleryCount; i++) {
        RECT r = { i * elemWidth, galleryTop, (i+1) * elemWidth, height };
        normalElements[i]->SetPos(r);
    }
}
```